A status of **Active** on a customer-owned Google Cloud Storage bucket in Enterprise Frontier Safeguards (EFS, in beta) can appear before any object has arrived, so it isn't a delivery check. After sending test requests to the workspace, list the `slab/` folder:

```bash
gcloud storage ls gs://<bucket_name>/<organization_id>/safeguards-data/slab/
```

When the command still ends with "One or more URLs matched no objects.", get in touch with your Anthropic account team, whatever the Claude Console status reads.